The `anthropic-java-ecosystem-test` module of the anthropics/anthropic-sdk-java repository includes a Java 8 check and a Kotlin check, and both select a JDK 8 via Gradle toolchains. On a local machine with no JDK 8 installed, these checks are skipped, so `./gradlew test` still works. Installing any JDK 8, for example Temurin 8, makes them run locally. CI behaves differently: it always provisions a JDK 8 and fails if it is missing, so the checks can never be silently skipped there.